**From a first question to a follow-up with context**

After Claude replies to an opening question, the application saves that reply in its message list, marked as an assistant message, which is the label for text Claude produced. The user's next question is then appended as a second user message. Finally the whole list goes out in a new request, so Claude sees the opening question, its own answer and the follow-up. This sequence is the multi-turn conversation flow for the Anthropic API, which retains nothing between calls.